A `null` or omitted `purview_sensitivity_labels` in the Compliance API stands for "no answer recorded." It is not a statement that the file lacks a Microsoft Purview sensitivity label; the file can still have one. Causes include an organization that doesn't get labels, an upload that predates labels being on, and some ways of adding a file. Label reporting is a beta for Claude Enterprise, and organizations with zero data retention or a HIPAA-ready Enterprise plan are among those that don't receive it.